Advancement decisions that are ad-hoc, possibly inconsistent and opaque to the community are what the Model Context Protocol (MCP) project risked without defined roles. As adoption grew, the project needed to show contributors a route to leadership, grant merge rights and similar high privileges only after trust was earned, support organizational diversity, scale its work and formally recognize effort. These five needs, named contributor development, trust building, organizational diversity, scalability and recognition, form the motivation of SEP-2148, "MCP Contributor Ladder", created 2026-01-15.